# Worked example: loading many Zoom users with fewer or better-paced calls

An app needs details for a long list of Zoom users. The rate-limiting guide in the partner-built Zoom plugin (rest-api skill, Anthropic's knowledge-work-plugins repository) supplies three techniques for this job. In its examples, `zoom.request` takes an HTTP method and a path.

**First, ask for users in bulk.** A loop over `GET /users/${id}` makes one API call per user, N in total, and the guide advises against it. The paginated list endpoint `GET /users?page_size=300` costs a single call for each page.

**Second, pace any individual calls that remain.** For high-volume applications with many concurrent requests, the guide's Strategy 3 is a queue class, `ZoomRateLimitedQueue`. Its first argument, `requestsPerSecond` (default 10), serves as the maximum number of requests running concurrently. Its second, `minDelayMs` (default 100), is how long the queue pauses after dispatching a request or while it waits for a free slot.

```javascript
// Usage — process 10 requests/sec max
const queue = new ZoomRateLimitedQueue(10, 100);

const userIds = ['user1', 'user2', 'user3', /* ... */];
const results = await Promise.all(
  userIds.map(id =>
    queue.add(() => zoom.request('GET', `/users/${id}`))
  )
);
```

Each `queue.add` call hands back a promise, which is why `Promise.all` can gather every result.

**Third, avoid repeating a recent GET.**

```javascript
const cache = new Map();

async function cachedGet(path, ttlMs = 60000) {
  const cached = cache.get(path);
  if (cached && Date.now() - cached.time < ttlMs) {
    return cached.data;
  }
  const data = await zoom.request('GET', path);
  cache.set(path, { data, time: Date.now() });
  return data;
}
```

The path is the cache key and every entry carries a timestamp. With the default time to live, a second request for the same path within 60 seconds is served from the `Map`.